**Q: I've never written a legal response template before. What should I work out before drafting any wording, going by Anthropic's legal plugin?**

The Template Creation Guide in the legal-response skill (`/legal-response`) of Anthropic's Legal Productivity Plugin begins with two sets of questions. The first step, defining the use case, asks what type of inquiry the template addresses, how frequently it comes up, who the typical audience is, and what the typical urgency level is. The second step, identifying required elements, asks what information must be included in every response, what regulatory requirements apply, and what organizational policies govern this type of response. Defining variables is the third step, and drafting the template comes fourth.